**Q: My trust logic is messier than comparing the JWT's subject. What else can a federation rule check?**

A Workload Identity Federation rule, which decides whether Anthropic accepts your identity provider's JWT, offers four matchers that you can combine freely:

- `subject_prefix` is an exact match, such as `system:serviceaccount:prod:worker`, or a prefix match when it ends with `*`.
- `audience` is an exact match.
- `claims` is a map of exact claim values.
- `condition` is a Common Expression Language (CEL) expression, meant for complex logic like yours.

Two constraints apply. You must set at least one of `subject_prefix`, `claims`, or `condition`, so `audience` can't be the only matcher. All configured matchers must also pass for Anthropic to accept the JWT, so adding one narrows the rule and never offers an alternative way in.